A retired mathematics teacher plans to start a long attempt on an old open question and then go to bed. Two things concern her: the run might pause overnight to ask her something, or it might cut corners if the question seems simple.

The siege skill of Anthropic's math-proof plugin for Claude Code gives its orchestrating session, the Claude session that runs the protocol, instructions on both points. The session is told to run the steps exactly, keep the files in order, and act on the one mechanical verdict that the bookkeeping script prints. It is told never to skip, merge or reorder steps because the problem looks easy or hard. On her first concern the wording is direct: "Work unattended to the end: there is nobody to answer questions."